The multiagent red-team pass is one of the extensions suggested in the CLAUDE.md of the assistant-ui × Claude Managed Agents quickstart (anthropics/claude-quickstarts). It adds a coordinator roster so that the analyst agent hands its numbers to a reviewer that has no tools:

```
multiagent: { type: "coordinator", agents: [...] }
```

The handoff events, `session.thread_created` and `agent.thread_message_sent/received`, already arrive on the session stream. The app's reducer, `lib/managed-agents/reducer.ts`, currently ignores them, so the extension needs a rendering branch as well.